**A heap snapshot with no message text**

Kenji was chasing heavy memory use in a long Claude Code session. He took a heap snapshot, searched it for a phrase from his conversation and found nothing, although he wanted to see which messages were involved.

Claude Code 2.1.359 (January 5, 2027) changed `/heapdump` to leave message text out of the heap snapshot. To keep the text, Kenji adds a flag:

```
/heapdump --with-text
```

The default snapshot from plain `/heapdump` is not empty of his material. It keeps sizes and the names of classes, functions and properties, and those names can come from his data. The difference between the two commands is the message text, which only `/heapdump --with-text` retains.